**Groups (Zoom Phone API)**

Groups is a Zoom Phone API tag with three operations, as inventoried in the partner-built Zoom plugin for Claude. Two of them work on a group policy, selected by `groupId` and `policyType`: GET returns the policy details and PATCH updates the policy. The third is a GET that returns a group's phone settings.

```
GET   /phone/groups/{groupId}/policies/{policyType}  GetGroupPolicyDetails
PATCH /phone/groups/{groupId}/policies/{policyType}  updateGroupPolicy
GET   /phone/groups/{groupId}/settings               getGroupPhoneSettings
```